To stop after the first ten results of a Claude Admin API list in Python, the loop has to end itself, for instance with `break`. Left alone, iterating over members, invites, workspace members or API keys continues past the first page, since the SDK fetches further pages automatically. The argument that looks like a cap, `limit`, only controls how many items one page holds.

```python
client = anthropic.Anthropic()

for count, invite in enumerate(client.organization.invites.list(limit=10), start=1):
    print(invite.email)
    if count == 10:
        break
```